After an interrupt, the last status a client saw for a dynamic workflow run in Claude Managed Agents (beta) may be out of date. The run could have paused without announcing it, or resumed without announcing it. Logic that blocks until a pause notice arrives, or until a matching resume notice arrives, could wait for something that never comes. The two events that can go missing in this situation are `workflow_run.status_idle`, for a pause after an interrupt, and `workflow_run.status_running`, for a resume after one.